Two engineers have finished packaging their company's release-notes routine for Claude Cowork. One assumes it is only for colleagues. The other thinks teams elsewhere might find it handy and asks whether outsiders could ever install it.

Both outcomes are possible. A custom-built Claude Cowork plugin can stay private to the organization, or it can be published to a marketplace for others to install. A plugin here means a folder the team builds itself, which can hold skill files, slash commands, subagents, and a manifest listing the MCP servers it depends on.

Building a plugin therefore doesn't commit the engineers to sharing it. If the routine only makes sense inside their company, it can remain private to their org. If they want other people to use it, publishing to a marketplace is the way to make it installable.